When an operation has to execute in your own code, such as looking up an order in your application's database, Claude Managed Agents (beta) lets your application do the work and hand the result back so that Claude can carry on with its task. A tool that works this way is called a custom, or user-defined, tool. If the lookup is already offered as a tool by an MCP server, the mechanism is different: the agent receives it through the MCP connector.